**Claude Opus 4.7 and Claude Opus 4.8 in the executor role**

Either `claude-opus-4-7` or `claude-opus-4-8` can be the executor, the top-level `model` of a Claude API request using the beta advisor tool. The advisor, set in the tool definition's `model`, must be one of thirteen: `claude-mythos-5-2`, `claude-fable-5-2`, `claude-mythos-5-1`, `claude-fable-5-1`, `claude-mythos-5`, `claude-fable-5`, `claude-opus-5-6`, `claude-sonnet-5-6`, `claude-opus-5-5`, `claude-opus-5`, `claude-opus-4-8`, `claude-opus-4-7` or `claude-sonnet-5-5`. Four models that advise other executors are invalid for these two: `claude-opus-4-6`, `claude-sonnet-5`, `claude-haiku-5-5` and `claude-sonnet-4-6`.